A finished file or a completed action, obtained by describing the job a single time and checking back later, is the pattern of Claude Cowork, Anthropic's mode for delegated work. Text to read, copy or carry somewhere else, produced while the person stays in the conversation for each turn, is the pattern of Claude Chat. Knowing which output is wanted, and whether one plans to stay for every turn, identifies the mode.